**Letting through or refusing requests in a Claude Tag Bundle Domain**

Requests covered by a Claude Tag Bundle Domain meet one of two outcomes, chosen by a `type` value. With `type: "allow"` they pass, and the object is `BetaClaudeTagBundleDomainAllow`; with `type: "block"` they are refused, and the object is `BetaClaudeTagBundleDomainBlock`. The set is open, as further action types can be added. The beta Claude API groups these objects under one union type:

```
BetaClaudeTagBundleDomainAction = BetaClaudeTagBundleDomainAllow or BetaClaudeTagBundleDomainBlock
```